**Keeping a prompt on every search, fetch, or command**

To make sure members keep confirming each web search, page fetch, or shell command in Claude for Government, an administrator turns on a sub-setting of the matching card. The **Web search** card has **Require approval for each search**, the **Web fetch** card has **Require approval for each fetch**, and the **Shell commands** card has **Require approval for each command**. Each one neutralizes, for its own tool, the choice that otherwise lets users silence most tools' future prompts: **Always allow**.